An account manager with customers on three continents suspects that some performance complaints come mostly from certain parts of the world. In the general pile of comments, he cannot tell, and he asks whether AI analysis has helped anyone with this.

According to Anthropic's Claude Enterprise case study, it helped Sourcegraph, a code intelligence company with a global user base. Sourcegraph used Claude to synthesize and analyze the community feedback it collects. With Claude's analysis, the company was able to identify and address regional performance feedback, and that led to more tailored solutions for its users around the world. The study says this approach contributed to improved customer satisfaction and retention, and it names faster issue resolution as the way that happened. These outcomes are the case study's own claims about Sourcegraph.